A data team can learn which of its data assets matter most across a company by tracking the artifacts Claude produces in response to teammates' questions. One team doing this handles strategic questions and builds the context behind self-serve, while product, growth, RevOps and finance take their data requests and initial analyses to Claude in Slack first and get answers grounded in dbt models. That team is at Descript, the AI-powered video editing platform, whose use of Claude Tag appears in Anthropic's Claude Tag guide for startups.